Farah, a build engineer, has let sandboxed sessions use a tool's folder under her local application data for weeks. This morning a new session is refused that same folder, and her configuration has not changed.

Anthropic Sandbox Runtime (srt), in alpha on Windows, refuses paths above an exclusion from the profile read grant. Two exclusions are wildcards: `EBWebView` under any directory of `%LOCALAPPDATA%` or `%LOCALAPPDATA%\Microsoft`. For these, "above" means that such a directory exists beneath the path now, so a tool's own directory there is grantable until one appears in it.

The check runs when a session starts, for every session and with kept write roots included, but not continuously. Farah should look for a new `EBWebView` directory in the folder. She should also confirm the folder can be listed, since a path that exists and cannot be listed is refused like one that holds a store.